**Q: So `cost-optimize` is the only workflow related to `latency-optimize`, right? I'm mapping out the claude-api skill for my team.**

Your map needs four more entries. `cost-optimize` is the sibling workflow for spend, and apart from it the latency workflow can hand over to these:

- `build-eval`
- `prompt-audit`
- `hillclimb`
- `preserved-thinking-migration`

The part of the latency guide titled "Start from what the user asked" says when each handover applies. For your team's notes, record how permission works too: agreeing to move to another guide only starts it. That guide's sign-offs and billed runs each keep their own yes, so approving a handover is not approval to spend.